**Counting silent steps, then reminding**

Silent-step counting is the technique Anthropic documents for Claude agents that go quiet during a long run of tool calls while a person waits. The application tracks each tool-calling step that shows the user nothing. Once several such steps have piled up, it sends a turn-scoped system message, an instruction that lasts until the next user message, asking Claude for an update. Holding the reminder back until then means it arrives only when it's needed. The technique relies on beta features of the Claude API: `thinking-display-updates-2026-08-18` for progress updates and `mid-conversation-system-clear-at-2026-08-21` for the turn-scoped message.